# Worked example: an exercise research assistant with Claude's web search tool

A developer is building an assistant on the Claude API that answers training questions with cited research. A typical user asks which exercises best build leg strength.

**Choosing the tool.** The job involves finding authoritative sources and doing research that needs up-to-date information. Both are among the uses for which Claude's built-in web search tool works best, alongside fact-checking, current events and recent developments, and specialized information that is missing from Claude's training data. The developer's organization enables the Web Search tool in the settings console first, as it must before the tool is used.

**Choosing the sources.** For exercise or medical advice, the developer wants evidence-based material and not random blog posts. Restricting searches to nih.gov, the domain of PubMed, achieves that. The `allowed_domains` field of the Python schema carries the restriction:

```python
web_search_schema = {
    "type": "web_search_20250305",
    "name": "web_search",
    "max_uses": 5,
    "allowed_domains": ["nih.gov"]
}
```

The schema goes in the `tools` array of the API call.

**Showing the answer.** When the response comes back, the assistant puts the search results at the top of the screen as a list of sources. Claude's text blocks follow as ordinary content. Wherever a statement has a citation, the assistant displays it inline with four details: source domain, page title, URL and quoted text. A user reading about leg exercises can then see how Claude reached its answer and which nih.gov pages stand behind it.